**Q: I'm using the TypeScript Agent SDK. Is there a way to change a setting from my code and have it stick for future sessions?**

Yes, for two settings. The `Query` object in `@anthropic-ai/claude-agent-sdk` has an `updateSettings()` method that writes one allowlisted key, with a string value, to a settings file on disk. Later sessions that load the same settings source pick the value up.

You name a source, and each source accepts exactly one key:

| Source | Accepted key |
| :- | :- |
| `"localSettings"` | `outputStyle` |
| `"userSettings"` | `effortLevel` |

The `"userSettings"` source requires TypeScript SDK v0.3.277 or later. `updateSettings()` is not a general settings editor: a request that carries any other key is rejected, and deleting a key isn't supported.